The dashboard at a commercial greenhouse shows the irrigation-planning agent as busy, yet the watering schedule for one bay has not advanced in hours. The developer's code looks for pending questions only after a run reports that it has gone idle.

That assumption does not always hold in Claude Managed Agents (beta). A tool call can wait for your answer while the session's status stays `running`. This happens in two cases: when workflow runs are open, and in a session with async tools.

The developer should answer each call when its event arrives instead of waiting for the `session.status_idled` webhook. With async tools, his scheduled check of sessions should also look through `running` ones for calls that are still waiting.